An online bookseller's engineer joined the orders table to shipments, filtered out test accounts, and got a customer count that feels wrong. Some rows also have no country recorded.

Three checks in the pre-delivery QA checklist of the validate-data skill, from Anthropic's Data Analyst plugin, apply directly. Null handling means checking null rates in key columns and making sure nulls are handled appropriately, by being excluded, imputed or flagged. Deduplication means confirming there is no double-counting from bad joins or duplicate source records. Filter verification means confirming that all WHERE clauses and filters are correct, with no unintended exclusions.

In his query, the blank country values are a null handling question, the orders-to-shipments join is a deduplication question, and the test-account filter calls for filter verification. He gives the SQL and its results to `/validate-data`, which accepts queries with their results as input.